The ic-memo skill in Anthropic's anthropics/financial-services repository gives a standard format for an investment committee memo with nine numbered sections. In order, they are I. Executive Summary, II. Company Overview, III. Industry & Market, IV. Financial Analysis, V. Investment Thesis, VI. Deal Terms & Structure, VII. Returns Analysis, VIII. Risk Factors and IX. Recommendation.